A colleague finds the real bug while a rollback is in progress at a comic-book subscription service: it was a configuration typo, and the newer version is fine. The backup is already loaded into its own database, but nothing has been renamed yet.

In a Docker Compose restore of self-hosted Claude Managed Agents, the new release can still be brought back until the databases are swapped. The developer is working in the old Compose directory, so she stops what's running there:

```bash
docker compose down
```

Then she moves to the new Compose directory and starts the new release:

```bash
docker compose up --build -d
```

Both commands go in the terminal that she set up for the restore. This way back is available only before the swap, the step that gives the restored database the current database's name.